**Questions from a team taking its Admin API tooling from Claude Console to Claude Enterprise**

*We already send invites for a Claude Console (Claude Platform) organization. Do the paths change for Claude Enterprise (claude.ai)?*

No. Both organization types use the same member and invite endpoints. `POST /v1/organizations/invites` issues an invitation. `GET /v1/organizations/invites` and `GET /v1/organizations/invites/{invite_id}` report its status, and `DELETE /v1/organizations/invites/{invite_id}` takes it back while it is still unaccepted. You will need an Enterprise Admin API key, and Claude Enterprise has its own set of organization roles.

*Can we try out group and custom-role code on the Console organization first?*

That won't work, because those endpoints exist only for Claude Enterprise.

*How do we find out what a custom role allows?*

Three read endpoints cover custom roles:

```text
GET /v1/organizations/rbac_roles
GET /v1/organizations/rbac_roles/{rbac_role_id}
GET /v1/organizations/rbac_roles/{rbac_role_id}/permissions
```

The first lists the organization's roles, the second returns one role, and the third returns the permissions that role grants. They accept a key with the `read:members` scope.

*What else becomes available on the Enterprise side?*

Claude Enterprise organizations can call endpoints for plugins, project tags, Claude Tag, spend limits and Claude Academy enrollments, none of which Claude Console offers. Two of them, project tags and Claude Tag, are in beta.

*Does every Enterprise organization get all of those?*

Claude Academy enrollments carry an exception. The endpoints are unavailable to Claude Enterprise organizations with HIPAA readiness enabled, so tooling shared across several organizations should not assume that they are present.